**Retiring a flag from a distributed command**

Replacing an option in a distributed Claude Code slash command need not cut off the old one immediately. During a deprecation period the command accepts both the old and the new flag. Someone using the old flag sees a warning with the deprecation version, the planned removal version, the replacement flag shown side by side (`/command --old-flag value` becomes `/command --new-flag value`), and a pointer to a migration guide such as `/command migrate`; the deprecated behavior then still runs. This is the deprecation-warning recommendation in the marketplace-considerations reference of plugin-dev's command-development skill.